**ChEMBL or Open Targets: which Claude connector should I pick for early drug discovery work?**

Choose by the question you are asking, because the two Claude for Life Sciences connectors cover different ground. The ChEMBL connector gives Claude a manually curated repository of bioactive molecules with drug-like properties, along with their biological targets and quantitative activity measurements. It suits questions about compounds and their measured activity. The Open Targets connector gives Claude access to the Open Targets Platform, which is used to identify and prioritize therapeutic drug targets based on disease associations. It suits questions about which targets to pursue for a disease.